The head of a customer support team wants to know how an automated assistant could be tested on real work such as rebooking a traveler. A polite reply tells him little. He wants to know whether the booking ended up right.

τ-bench, Sierra's open-source benchmark for agentic tool use, tests that kind of task. An agent talks to a simulated user over multiple turns and calls domain tools along the way, such as looking up reservations, changing flights and issuing refunds. Scoring is pass/fail: the task passes when the final state of the database matches the goal, and fails when it does not.

Anthropic's Picking the Right Model workshop, in the `anthropics/cwc-workshops` repository, offers τ-bench as the fallback evaluation for attendees who have none of their own, and gives the install steps in `rightmodel/TAU_BENCH_SETUP.md`.